**Two ID prefixes: `claude_proj_` and `chan_`**

Project rows in Claude's usage and cost analytics API (reports by project and project tag are in beta, header `analytics-usage-cost-2026-08-24`) can carry IDs with either of two prefixes, and the prefix affects how a report reads.

A classic project bundles chats and has an ID that starts with `claude_proj_`. Upgrading it creates a project with a separate `chan_` ID, while the classic project retains its original ID. What a team regards as one project can therefore be listed under both. A filter has to name each ID:

```
claude_project_ids[]=claude_proj_...&claude_project_ids[]=chan_...
```

In a report by project tag, the result depends on whether the upgrade copied the classic project's tags. When it did, usage under the two IDs falls under the same tag value, and this lasts until a tag changes on either one. When it didn't, the `chan_` ID's usage has no tag value for the period before a tag is set on that ID.

The prefix matters in a second place: usage that had no project when it occurred. Such usage normally stays in the rows with no project. The exception is unassigned usage from before December 15, 2026 (UTC), which can be listed under the project that its session had at the last calculation of the data. Only a project whose ID starts with `claude_proj_` can receive it. If the session's project has a `chan_` ID, the usage is in the rows with no project.

That older usage is not fixed in place either. A past month's split by project can be recalculated, which can send the usage into a project for the first time, into a different project, or into the rows with no project. Its tag value after the move is the value that the new project had when the usage occurred.